Tool definitions in mid-conversation system messages are a beta feature of the Claude API that Anthropic announced on September 22, 2026. A mid-conversation system message is a system message placed partway through a conversation, and with this feature it can carry a tool's full definition. The result is that a developer can change how a tool is defined while the conversation is under way and still keep the prompt cache built up to that point.